**Q: What does the law-student plugin do with the outlines, exams and essays I upload at setup?**

Part 4 of `/law-student:cold-start-interview`, in Anthropic's claude-for-legal repository, is the materials intake. It runs 3-5 minutes and collects the seed documents that other skills draw on. `/law-student:outline-builder` learns your outline format and depth. `/law-student:exam-forecast` takes professor patterns from past exams. `/law-student:legal-writing` picks up your writing voice from graded essays, and `/law-student:irac-practice` uses feedback patterns. The number of documents matters too: sharing fewer than 10 puts a LIMITED DATA flag on your practice profile, and outputs stay thinner until more is added.